**Timeline of one session: from an S3 path to the first tool call**

This timeline follows a CSV file through Claude Managed Agents (beta, header `managed-agents-2026-04-01`). The environment is self-hosted, and `ant beta:worker poll --on-work` calls a spawn script that launches a fresh sandbox for each session.

**First moment: the session is created.** Application code written with the Python SDK runs:

```python
session = client.beta.sessions.create(
    agent=agent.id,
    environment_id=environment.id,
    metadata={"input_file": "s3://my-bucket/data.csv"},
)
```

The session now carries an S3 path as a reference. No file has moved. Anthropic won't mount `data.csv` into a self-hosted sandbox, which leaves the job to the launch code.

**Second moment: the work is claimed.** The `ant` CLI passes the work item JSON to the spawn script on standard input. The item identifies the session by ID, but the S3 path isn't in it, since work items don't carry metadata. The script therefore calls `GET /v1/sessions/{session_id}` and reads `metadata` from the session that comes back.

**Third moment: the file is staged.** Holding the path `s3://my-bucket/data.csv`, the script places the file in the sandbox's working directory. This has to be complete before any tool runs.

**Fourth moment: tools run.** The agent's tools start with the data already in place.

The first three moments are the staging procedure, and their order is fixed: write references into `metadata`, retrieve the session and read them in the spawn script or `--on-work` handler, then stage the files ahead of any tool.